Anthropic locates an Okta server's JWKS (JSON Web Key Set) by loading `.well-known/openid-configuration` and following the `jwks_uri` that the document advertises. This behavior is discovery mode, selected with `"jwks": {"type": "discovery"}` on the federation issuer in Claude API Workload Identity Federation. The `issuer_url` field holds the Okta custom authorization server URL, as in this example:

```json
{"name": "okta-prod", "issuer_url": "https://acme.okta.com/oauth2/aus1a2b3c4d5e6f7g8h9", "jwks": {"type": "discovery"}}
```